**The `<example>` tag in the chain-of-thought SQL prompt**

In the Claude Cookbook guide "Text to SQL with Claude" (September 23, 2024), the `<example>` tag wraps one few-shot example in the chain-of-thought prompt, and all examples sit inside `<examples>`. Each has three parts: a `<query>`, a `<thought_process>` of numbered steps, and an `<sql>` answer. Together they show Claude the reasoning format to follow.

```
<example>
<query>List all employees in the HR department.</query>
<thought_process>
1. We need to join the employees and departments tables.
2. We'll match employees.department_id with departments.id.
3. We'll filter for the HR department.
4. We only need to return the employee names.
</thought_process>
<sql>SELECT e.name FROM employees e JOIN departments d ON e.department_id = d.id WHERE d.name = 'HR';</sql>
</example>
```